In the CSV download from Claude Academy's Org reports, `badge_issued_at` records when a learner earned the completion badge for a course, and `state` records their status. If a learner's badge is deleted, the row for that course shows Completed in `state` and an empty `badge_issued_at`. The row stays that way until the learner claims a new badge.